patent-search-report-reviewer is a skill in Patsnap's Patsnap IP Plugin that reviews and quality-checks reports that already exist. The report types it covers are patent search, novelty and inventive-step, FTO (freedom-to-operate), EoU and invalidity search reports. Among the things it checks are the search terms and queries, the selected references and the original evidence. The plugin is listed in the Claude plugin marketplace.